Managed Agents is one part of Claude Platform where token counting is not available. Token counting is the feature that reports how many input tokens a message contains before that message is sent to Claude, and Anthropic offers it through the Messages API instead. A developer who builds on Managed Agents therefore has no token counting feature on that surface, while one who works with the Messages API can call its `messages/count_tokens` method.